Priya leads a two-person team launching a career-coaching site where sessions happen in a Zoom meeting embedded on the page. She has a week before launch and wants a short list of what to tell users and what to set up so that the most people have a working call.

The browser-support reference in the Zoom plugin for Claude offers four recommendations for maximum compatibility with the Zoom Meeting SDK for Web. Use Chrome or Edge on desktop. Enable the SharedArrayBuffer headers (the reference names COOP/COEP) so HD features work. Test on iOS Safari to cover mobile users. Provide fallback messaging for features a browser doesn't support. The last point matters because support varies: Safari lacks virtual backgrounds, Firefox lacks tab audio sharing, and phones cannot send a screen share, so users on those browsers need to be told what is missing.